Every question to a machine shop's maintenance assistant carries the same long equipment manual as its system prompt, passed to the Claude API as a plain string. The developer wants the API to stop reprocessing that identical opening on each call.

Prompt caching addresses this. A cache breakpoint goes on a content block, by adding `"cache_control": {"type": "ephemeral"}` to it. To cache the system prompt, the Claude Cookbook on latency optimization replaces the plain string with a list holding one text block that carries the breakpoint, which places the breakpoint at the end of the system prompt. Its Python helper copies a block and adds the key. The reply's `usage.cache_creation_input_tokens` and `usage.cache_read_input_tokens` report cache writes and cache reads.

```python
def cached(block):
    return {**block, "cache_control": {"type": "ephemeral"}}

request["system"] = [cached({"type": "text", "text": system})]
# [{"type": "text", "text": system, "cache_control": {"type": "ephemeral"}}]
```